A list of Microsoft Purview labels from the Compliance API may be incomplete once it has at least one entry. It is capped at 16 unordered items, each unique by `label_id` plus `entra_tenant_id`, and it can miss labels when the file is partly unreadable, names over 16, or contains a non-GUID ID. An empty list is firmer: all label locations for that file type were read, and nothing turned up except labels marked disabled or removed, if any. This is the `labels` array of a "found" `purview_sensitivity_labels` value.